A support tools engineer is connecting Claude to a remote desktop so that it can press buttons in a settings dialog. Sometimes the pointer already rests on the right button, and he wonders whether a position must still be supplied.

No position is required in that case. In the Claude Messages API's `computer` toolset, `ComputerLeftClickInput` clicks the left mouse button at the specified (x, y) pixel coordinate. When `coordinate` is omitted, the click lands at the current cursor position instead.

His handler for the `left_click` action therefore has two paths. If the input specifies a `coordinate`, it clicks at that pixel. If the input leaves `coordinate` out, it clicks where the cursor currently sits, without treating the missing value as an error. The toolset's `double_click` action follows the same fallback through `ComputerDoubleClickInput`.